Lacuna Research, a Claude marketplace connector for machine learning and AI literature search, also covers material linked to papers. With it, Claude can find code repositories, datasets and models that are connected to a paper. The listing names three hosting sites for these linked items: GitHub, Hugging Face and Zenodo.